**Claude Tag connectors**

Connectors in Claude Tag define which systems Claude can reach from Slack and the credentials it uses for each one. Examples include GitHub, Drive, Datadog and an organization's own APIs. An Owner or a Claude Tag admin sets them under **Claude's access**, either on the **Claude's connectors** tab or in bundles. A channel manager can also set connectors, but only for their assigned channels, and does so from the channel's Configure page.